A library network keeps its catalogue in a .NET service, and its developer wants Claude to check whether a book is on the shelf. She has been writing her own loop to spot Claude's requests and dispatch them to methods. The tool runner, in beta in the Claude C# SDK, performs that loop. She describes each capability as a `BetaRunnableTool` holding a `Name`, a `Definition` (a `BetaTool` with `Name`, `Description` and `InputSchema`) and a `Run` delegate, which fires when Claude calls the tool. Here, as in Anthropic's example, both objects carry the same name:

```csharp
using System.Text.Json;
using Anthropic.Helpers.Beta;
using Anthropic.Models.Beta.Messages;
using InputSchema = Anthropic.Models.Beta.Messages.InputSchema;

var checkShelf = new BetaRunnableTool
{
    Name = "check_shelf",
    Definition = new BetaTool
    {
        Name = "check_shelf",
        Description = "Check whether a book is available.",
        InputSchema = new InputSchema
        {
            Properties = new Dictionary<string, JsonElement>
            {
                ["isbn"] = JsonSerializer.SerializeToElement(new { type = "string" }),
            },
            Required = ["isbn"],
        },
    },
    Run = (toolUse, _) =>
        Task.FromResult<BetaToolResultBlockParamContent>("Available"),
};
```